Nadia, an architect, moves between a personal Claude account and a second one on the same iPhone. She has two Claude-made tiles: a plain push-up counter and a site-visit checklist that uses her location. After a switch and back, the counter is intact and the checklist is empty.

Both are custom widgets from Claude for iOS, in beta on the Pro, Max, and Ultra plans, and the outcome depends on what each one uses. Switching to another account or organization erases entered data if the widget uses a connected app or location, or gets its content from a scheduled task or a chat. Her checklist uses location, so its entries were lost. Other widgets, like the push-up counter, keep their data until she switches back.